**Publishing the token endpoint for a self-hosted deployment**

The address where a self-hosted Claude Managed Agents deployment trades workload authorization grants for access tokens must use `https` and carry no query. If it sits on a private address, its host has to match that of the authorization server's issuer URL. The server publishes it as `token_endpoint`, beside the exact `issuer` and a `grant_types_supported` list that includes the JWT bearer grant type. That document is RFC 8414 or OpenID Connect metadata, delivered without a redirect.